Licensed insurance agents who want to quote small-business commercial insurance from MGT inside a Claude conversation can add a plugin from the Claude marketplace for that purpose. Its use is restricted to licensed insurance professionals, and the quotes it produces do not count as insurance advice. The plugin is called MGT Quoting.